**The Kobiton Testing plugin: an overview**

Testing is a plugin in the Claude marketplace that links Claude to Kobiton, a mobile testing platform. Its marketplace listing names three purposes: managing devices, running automation suites and viewing test results. The plugin comes with a connection called Kobiton, which connects to api.kobiton.com.

Besides that connection, the package has three kinds of component. Five of them are skills: create-test-run, drive-automation-session, monitor-test-run, run-automation-suite and run-interactive-session. Two are commands, written with a leading slash: /doctor and /setup. The last is a single hook, SessionStart, which runs when a session starts.

One skill shows how plain language becomes action on a device. With run-interactive-session, a tester works interactively on a Kobiton device by describing what should happen, and the skill translates that intent into commands for a command-line interface (CLI). Some of those commands are WebDriver actions, such as finding elements, typing, clicking and swiping. Others are device operations, of which adb shell is one example.

The /doctor command has a different job from the skills, because it examines the tooling instead of an app. It runs health checks on the Kobiton automate plugin and looks at three things: the CLI, the credentials and the profile. These checks are read-only, which means that they inspect those items without altering them.

| Component type | Count | Names |
|---|---|---|
| Connection | 1 | Kobiton (api.kobiton.com) |
| Skills | 5 | create-test-run, drive-automation-session, monitor-test-run, run-automation-suite, run-interactive-session |
| Commands | 2 | /doctor, /setup |
| Hook | 1 | SessionStart |